A memory ID (`mem_...`) is the handle for one memory in a Managed Agents memory store, available in beta through the Claude API on Amazon Bedrock. Retrieving, updating and deleting a memory all work by passing this ID. It is stable across renames: when an update changes the memory's `path`, the `id` remains what it was before.